Four checks are applied to a Claude Managed Agents session in the openshell-policy quickstart from Anthropic's claude-quickstarts repository. The agent, read with the session's token, must match the profile taken from the operator's map and is refused if stopped. Its starting policy must prove inside the signed ceiling, the upper limit on network access for that kind of agent. The live policy of the OpenShell sandbox, whether new or existing, is proved too, and one final look is taken for a stop. These steps are named `admit`, `policy`, `verify` and `start`, and `dispatcher/hook.sh` implements them.